Program Files and Program Files (x86) are the two folders from which Claude Desktop on Windows lets an OpenSSH client that isn't Microsoft's, named by absolute path, make SSH remote session connections, and the client must be an `.exe` file. Starting with version 4.4212.0, a link or junction that leads outside those folders disqualifies the client, because Claude Desktop follows them all. A client under `AppData\Local` works only through the separate per-user setup. This folder condition applies to the value of `sshClientPath`.